**Experienced with the API, first time using an SDK helper for Claude structured outputs. What edits does the helper make to my schema on the way out?**

Structured outputs accept only part of JSON Schema, so most Claude SDK helpers rewrite a schema that uses unsupported features. Four changes happen before the request is sent:

1. Unsupported constraints, for example `minimum`, `maximum`, `minLength` and `maxLength`, are taken out.
2. Each constraint that was taken out is added to its field's description.
3. Every object gets `additionalProperties: false`.
4. String formats are filtered down to the supported list.

A helper that validates responses later checks them against your original schema. The Java SDK is the exception to all of this rewriting: it performs no transformation, and its local schema validation rejects unsupported constraints.